A warehouse supervisor is about to add a labeling tool to Claude and wants to know what comes with it before his team starts using it. He asks what pieces get installed and whether anything reaches an outside address.

For Barcode Generator, a plugin on the Claude marketplace, the listing's "What's included" part shows two components. The first is Pagespool for Zint, which connects to `api.pagespool.com`. The second is `barcode-generator`, whose description says when to use it: when someone needs a barcode, a QR code or a sheet of barcode labels to print. So the supervisor's answer is that the plugin brings these two parts, and the outside address named for it is `api.pagespool.com`, reached through Pagespool for Zint.